**I evaluate vendors for my engineering org, so I'm curious how Postman went about picking a model. What did they measure, and what tipped it toward Claude?**

Postman compared multiple model providers and measured output quality on development and coding tasks. By Postman's account in Anthropic's case study, Claude consistently delivered the best results, especially in code generation, and Postman then made Claude Opus 4.6 the default in its Agent Mode assistant. A second finding concerned single-shot performance: developers preferred a model that returned complete, usable outputs to one that kept asking for confirmation, and Claude stood out on that point. CEO Abhinav Asthana summarized the result this way: "Claude consistently performs at the top for development tasks."